A desktop photo-captioning program catches its sign-in callback on the user's own machine, at `127.0.0.1`. Its maintainer wants to switch that callback to `localhost`, and he wonders how anyone could prove ownership of such an address.

He doesn't have to. The program is registered as a Linked billing app, which belongs to Claude Platform OAuth (beta) and bills Claude API requests to customers' linked organizations. Redirect URIs on `localhost`, `127.0.0.1`, or `[::1]` count as local. They can sit outside the homepage's domain, and the Claude Console leaves them out of its domain checks.

The edit still has a cost on a live app: changing a local redirect URI sends the app to Anthropic's review, like any other redirect URI change. Until approval, only test users can make new connections, while linked customers stay linked. The exception is an organization with invoiced billing, whose changes aren't reviewed.